The fallback task in `orchestration_mode.py`, the Claude API's Python orchestration mode example, applies only when no command-line argument is given. It is selected by a conditional expression:

```python
task = (
    sys.argv[1]
    if len(sys.argv) > 1
    else "Explore the current directory, then give a thorough review: what it does, "
    "code-quality issues, and concrete improvements."
)
```

With an argument present, `sys.argv[1]` is used instead. Either way the agents run model-written bash commands without a sandbox in the directory where the script was started.